Carrying a system prompt over to a newer Claude model without editing it can raise spend and buy nothing. Anthropic measured a 36% increase in cost per ticket, with accuracy flat, when Claude Opus 5 received prompts written for Claude Opus 4.8. The baseline was those same prompts on Claude Opus 4.8. The figure averages 44 support tickets across six system prompts, each made by adding a single legacy prompting pattern to one clean prompt. This test is the support-desk prompt-audit evaluation, run in early August 2026.